**I just opened my first batch of outside counsel drafts from the litigation-legal plugin. What exactly am I supposed to check before I send one?**

Every markdown draft from the `/oc-status` skill in Anthropic's claude-for-legal repository ends with a note called the send gate. It opens by calling the email "a draft status email for attorney review before sending to outside counsel," and then names four things to check. The first is privileged content you did not intend to share outside the engagement circle. The other three are factual accuracy, tone, and budget posture. Go through those four for each email, and remove the note itself before the message leaves your hands.